Claude's own reasoning in an asset-comps analysis is kept apart from cited material: an inference or calculation is flagged with phrases like "this implies…" or "by our arithmetic…" and is placed neither inside a link nor immediately after one. Cited material is held to a matching limit. Linked words may not go beyond what the linked document says, every number, date or status gets the link that supports it, and facts drawn from several sources in one sentence are linked one by one. The writing style guide for asset-comps in anthropics/life-sciences calls this "one claim per link."